A request builder that reserves a constant token amount for reasoning on every call won't transfer unchanged to Claude's adaptive thinking. In that mode, the length of reasoning is Claude's decision per request, and developers steer it with effort and with the prompt rather than with a number. The parameter with no place in adaptive thinking is `budget_tokens`. Teams whose Claude API code sets it should follow the guide titled Extended thinking migration.